At a wine shop, a kiosk suggests pairings through the Claude API. The contractor who maintains it has not decided which current Claude model to migrate to, and he proposes polishing the prompt on the old model in the meantime so that the work is done in advance.

That effort is likely to be thrown away. Prompt wins do not transfer across Claude models: in measured cost-reduction work, gains of +30 and +15 points on two model families were each specific to their own model. An eval-driven cost search therefore settles the model first by testing model × effort combinations against the eval, freezes that choice, and only then starts the prompt hillclimb, the loop of editing the prompt and re-scoring it. The figures come from representative benchmark evals, so he should re-measure on the kiosk's own eval.